**I'm the Owner of our lab's Claude Team organization. Where do I turn on PubMed for the group?**

On Claude Team and Enterprise plans, an organization Owner adds the PubMed connector from the admin area. This connector gives Claude access to the U.S. National Library of Medicine's PubMed database of biomedical literature. The steps are:

1. Go to Admin settings > Connectors.
2. Click "Browse connectors".
3. Click "PubMed".
4. Click "Add to your team".

The starting point is Admin settings, which differs from the Settings > Connectors page where an individual user finds PubMed and clicks "Connect".